**Recording where each request ran**

While investigating uneven response times in a translation service, Elif wants to tag each log line with the part of the world where Claude processed the call. She tried inferring it from network traces and got nothing reliable.

The Claude Messages API includes this in its response. Inside the `usage` object, which reports billing and rate-limit usage, the field `inference_geo` gives the geographic region where inference was performed for the request. Inference here means running the model to produce the reply.

Elif can read `usage.inference_geo` from each response to POST `/v1/messages` and store it next to her timing data. The value describes that one request, so she records it per call instead of once for the whole service. The field is a string or null, and her logging code needs to accept a null value.